The Model Context Protocol (MCP) proposal that separated request payloads from the RPC method definitions carrying them was written by @kurtisvg and dates from 2025-08-08. Nobody sponsored it. It went through pull request #1319 as a Standards Track proposal and reached Final status. Its number matches the pull request: this is SEP-1319, and its full title is "Decouple Request Payload from RPC Methods Definition".